# How to put Claude Code on your PATH in Windows PowerShell

PATH is the list of folders that a shell searches for programs. When PowerShell reports that `claude` is not recognized after you install Claude Code, work through these steps in order.

**1. Confirm that the program exists.**

```powershell
Test-Path "$env:USERPROFILE\.local\bin\claude.exe"
```

`True` means the native installer placed the program, so continue. `False` means there is no native install. In that case install Claude Code, unless you already installed it another way, such as with npm or WinGet, which calls for a check for conflicting installations.

**2. Look for the install folder in PATH.**

```powershell
$env:PATH -split ';' | Select-String '\.local\\bin'
```

A line such as `C:\Users\you\.local\bin` shows that the folder is already in PATH, and you can move on to checking for conflicting installations. Empty output means you need step 3.

**3. Add the folder to your User PATH.**

```powershell
$currentPath = [Environment]::GetEnvironmentVariable('PATH', 'User')
[Environment]::SetEnvironmentVariable('PATH', ("$currentPath;$env:USERPROFILE\.local\bin" -replace ';+', ';').TrimStart(';'), 'User')
```

**4. Restart the terminal and verify.** The change takes effect only after a restart. Then run:

```powershell
claude --version
```

**5. Check two causes if a new terminal still can't find `claude`.** A terminal that runs inside an editor takes its PATH from the editor, so quit and reopen the editor. The change may also not have been saved. Print the stored value and look for `.local\bin`:

```powershell
[Environment]::GetEnvironmentVariable('PATH', 'User')
```

If `.local\bin` is missing from the result, run both commands from step 3 again.